Spotting leads that have gone quiet, setting reminders for the next follow-up, and seeing who wrote back are three tasks around following up with GoHighLevel leads. All three are handled, in addition to drafting SMS or email replies for waiting leads, by the MakeBox plugin in the Claude marketplace named Lead Follow-Up for GoHighLevel.